A `content_block_delta` event in Claude API streaming carries a delta, meaning an incremental update to a content block of the response. According to the Claude documentation used in the Claude Cookbook guide "Retrieval augmented generation" (published July 2, 2024), the event could contain two types of delta: `text_delta` and `input_json_delta`. In the guide's recorded evaluation, the Claude 3.5 Sonnet judge passed an answer that named both types.